**Q: Can I drop the `network_mode` line from cloudflared in my Claude Platform MCP tunnel stack? And where does the proxy find its config?**

Keep that line. The `cloudflared` service targets `http://localhost:8080`, and sharing the proxy's network namespace is what makes that address reach `mcp-proxy`:

```yaml
cloudflared:
  command: tunnel --no-autoupdate run --url http://localhost:8080
  environment:
    - TUNNEL_TOKEN
  network_mode: "service:mcp-proxy"

mcp-proxy:
  volumes:
    - ./config/mcp-proxy.yaml:/etc/mcp-gateway/config.yaml:ro
    - ./data:/data:ro
```

This excerpt omits the images and hardening settings. `cloudflared` takes the tunnel token from the `TUNNEL_TOKEN` environment variable. The proxy sees your `./config/mcp-proxy.yaml` at `/etc/mcp-gateway/config.yaml` and the `./data` folder at `/data`, both read-only. MCP tunnels on Claude Platform are in research preview.